**Where is the Safety Cases API available, and is it still beta?**

*I assumed the Safety Cases API only applied to the newest Claude models on the Claude API. Is that right?*

The coverage is wider than that. The Safety Cases API, which lets your tools list Safety Cases from Anthropic, read their flagged messages, and respond, is in beta on every model. It covers the Messages API on three platforms: the Claude API, Claude Platform on AWS, and Claude Models on Google Cloud (Anthropic managed). Its status is beta on all three. Some details vary by platform. For example, on AWS and Google Cloud you can't read a message that was sent with a user profile, while on Claude Platform some Enterprise Admin API keys can in some organizations.